# Test plan: result content from a browser use executor

These cases check what an application returns for the browser use tool (`browser_toolset_20260801`). The executor is the application code that runs Claude's member tool calls; a batch is one assistant turn with several such calls.

| Case | Input turn | Expected results |
| --- | --- | --- |
| 1. Complete answers | `left_click`, `type`, `key` | Three `tool_result` blocks in one `user` message, each with `"toolset_name": "browser"` and a brief acknowledgment |
| 2. Page load | `key` with `{"text": "Enter"}` submits a search | The `key` result also holds a `browser_state` block showing the tab's new URL |
| 3. Tab management | A successful `list_tabs` | Exactly one `browser_state` block, no text, no image; the same for `new_tab`, `switch_tab` and `close_tab` |
| 4. Extra observation | `left_click`, `hover` | A fresh screenshot or accessibility tree may appear as an additional content block on the `hover` result |
| 5. Observation placement | `left_click`, `switch_tab` | Any extra observation goes on the `left_click` result |
| 6. Unknown reference | `left_click` on a forgotten `ref_3` | An error result from the executor |

**On cases 4 and 5.** The attached observation is optional and saves a round trip. It belongs on the last result that isn't a tab-management call, since those results have room for nothing except their `browser_state` block. A test should not demand a screenshot after every call: with supported models such as `claude-opus-5-6`, Claude typically closes a batch with `screenshot`, `read_page` or `get_page_text` itself.

**On case 6.** References like `ref_3` are element tags from `read_page` or `find`. The API has no way to notice that one is stale or unknown, so only the executor can catch it. Suitable text is `Error: ref_3 is stale or not found on the current page. Re-read the page to get fresh references.` Claude responds by reading the page again.